Two odd things show up in the logs of a library's catalog cleanup agent. An import command appears to have started twice, and on another day a command that a librarian had approved through the app came back as an error. Both happened about an hour into long turns.

Both fit the 1-hour limit in self-hosted Claude Managed Agents on Kubernetes and Docker Compose. A sandbox stops after about 1 hour, even mid-turn, and the turn continues in a new sandbox. A tool call interrupted by that stop runs again from the start. If your client had approved the call, it returns an error.

The unapproved import was therefore rerun from the beginning, while the approved command failed. Files in `/workspace` are kept, including any the interrupted call left, so a rerun can meet partial output from its first attempt. The client gets no event for the switch.